Claude Code Action includes progress tracking among its features. The action, which brings Claude Code to GitHub pull requests and issues, shows visual progress indicators in the form of checkboxes. Those checkboxes update dynamically as Claude completes tasks, so the indicator changes while the work goes on. The repository is anthropics/claude-code-action.